**Q: I'm new to Claude and already subscribed before I had my tax number handy. How do I add it now?**

You can add or change a Tax or VAT ID on a paid Claude account from the billing settings:

1. Log in to your Claude account.
2. Click your initials or name in the lower left corner and select "Settings".
3. Go to Settings > Billing.
4. Click the "Update" button beside your payment method.
5. Find the Tax or VAT ID field in the payment update form, and enter or modify the ID.
6. Save your changes.

The new details apply to future billing cycles only. Invoices that were already completed can't be updated retroactively.